**`enableOptimizeForSharedVideo` and its two checks**

`enableOptimizeForSharedVideo(true)` is a media stream method in the Zoom Video SDK for Web that optimizes a screen share for video content such as movies and animations. Two companion methods on the same `stream` object report on it: `isOptimizeForSharedVideoEnabled()` checks whether the optimization is on, and `isSupportOptimizedForSharedVideo()` checks whether it is supported. The screen-share guide in the partner-built Zoom plugin (anthropics/knowledge-work-plugins) lists all three under share quality optimization.

```javascript
await stream.enableOptimizeForSharedVideo(true);

const isOptimized = stream.isOptimizeForSharedVideoEnabled();
const isSupported = stream.isSupportOptimizedForSharedVideo();
```